# Resource templates in the Model Context Protocol

A Model Context Protocol (MCP) server can describe a whole family of resources with one object. In schema version 2026-07-28 that object is `ResourceTemplate`, a template description for resources available on the server. A client sends a `resources/templates/list` request, and the result carries the templates in its `resourceTemplates` array.

Only two fields are mandatory: `name` and `uriTemplate`. The six others, `title`, `description`, `mimeType`, `icons`, `annotations` and `_meta`, are optional.

```json
{
  "uriTemplate": "file:///{path}",
  "name": "Project Files",
  "title": "Project Files",
  "description": "Access files in the project directory",
  "mimeType": "application/octet-stream"
}
```

## The address pattern

The value of `uriTemplate` is a URI template as defined by RFC 6570. It is a pattern from which resource URIs can be constructed. In `file:///{path}`, the part in braces is the variable that gets filled in to produce the URI of a particular resource.

## The hint for the model

`description` states what the template is for. Its audience includes the language model: a client can use the text to improve the LLM's understanding of which resources are available, so it works like a "hint" to the model.

## The shared content type

`mimeType` makes a claim about every resource that the pattern matches, because it names the MIME type for all of them. A server should include the field only when all matching resources really have the same type. When a template covers resources of several types, the server should leave `mimeType` out, which the schema permits since the field is optional.